**Primary content fields and Claude Code `Tool(param:value)` rules**

`Tool(param:value)` rules in Claude Code can't match a tool's primary content field. Those fields are `command` for Bash and PowerShell, `file_path` for Read, Edit, and Write, `path` for Grep and Glob, `notebook_path` for NotebookEdit, and `url` for WebFetch. Since a compound command could bypass a rule like `Bash(command:rm *)`, Claude Code ignores it and emits a startup warning. Write `Bash(rm *)`, `Read(./path)`, or `WebFetch(domain:host)` instead.